**Editing, fetching or deleting one Zoom Team Chat message**

Updating a message in Zoom Team Chat uses the PUT method, and its operation ID is `editMessage`. Fetching that one message is a GET named `getChatMessage`, and removing it is a DELETE named `deleteChatMessage`. All three requests go to one path that identifies both the user and the message: `/chat/users/{userId}/messages/{messageId}`. They appear under the Chat Messages tag in the Zoom Team Chat API inventory, `team-chat.md`, kept by the Zoom plugin in the anthropics/knowledge-work-plugins repository.